Users of a coding practice app for iPad have started asking for more than short hints. They want a worked plan in several steps, followed by a sample function, and the developer wants the answer to show up in the view they are already using.

Anthropic's Swift package for Apple's Foundation Models framework, announced June 8, 2026, covers this case. The framework gives Swift apps native access to models, including Apple's on-device ones for fast, local tasks. With the package, a developer can hand off to Claude when a request calls for multi-step reasoning, code generation and more. Claude's response can then be streamed back into the same view. In the practice app, brief on-device tasks can stay local, while the plan and the sample function go to Claude and appear in the view where the learner asked.